**Q: Before it asks me for numbers, what does Step 4 of the clinical-trial-protocol skill pull out of my existing protocol text for the sample size work?**

It draws on two earlier sections. From Section 3, Objectives and Endpoints, Claude is instructed to take the description of the primary endpoint. From Section 4, Study Design, it is to settle two questions: whether the study is a randomized controlled trial (RCT) or single-arm, and whether it tests superiority (the intervention beats control) or non-inferiority (the intervention is no worse than control). These instructions come from `references/04-protocol-operations.md` in Anthropic's anthropics/healthcare repository and precede the prompts for statistical parameters.